The Granola listing in the Claude Marketplace includes four prompts under the heading "Try asking":

- "What did we decide about pricing in last week's meeting?"
- "Where do things stand with Acme across all our calls?"
- "Draft a follow-up email from today's call with Acme."
- "What was on the roadmap slide in Tuesday's planning meeting?"

They illustrate what a user can request from Claude after adding the plugin for Granola, the AI notepad for meetings.